**`hooks/hooks.json` requirements in the Claude plugin directory**

`hooks/hooks.json` must be valid JSON with a top-level `hooks` object, a `modules` array for a mod, or both. Inside `hooks`, use only the hook events and hook types that appear in the hooks reference, and give each HTTP hook an `https://` URL. The Claude plugin directory blocks a plugin that breaks any of these rules, as part of confirming that Claude Code can load the file. Invalid JSON appears in the report as **hooks.json is invalid**.